**Status Brief: MCP Server Cards as of the 2026-03-26 Charter**

On 2026-03-26 the changelog of the Server Card Working Group recorded its initial charter. The group belongs to the Model Context Protocol (MCP) community and defines Server Cards, standardized documents that help clients discover MCP servers. The statuses and targets below are those the charter listed.

**Active work items**

| Item | Status | Target | Champion |
| - | - | - | - |
| SEP-2127: MCP Server Cards | Draft | End of March | @dsp-ant |
| Reference implementation in Tier-1 SDKs | None given | End of April | To be determined |

SEP-2127 is a specification proposal filed as pull request 2127 in `modelcontextprotocol/modelcontextprotocol`. The dates in the table were targets, so they do not show that either item was finished.

**People**

The handle @dsp-ant belongs to David Soria Parra of Anthropic, who is both the champion of SEP-2127 and one of two leads. The other lead is Sam Morrow Drums of GitHub (@SamMorrowDrums). Both were given 6-month terms ending Aug 14, 2026. The membership list had one more name, Tadas Antanavicius (@tadasant), at the WG Member level.

**How success is measured**

The charter set four criteria:

- Core Maintainers accept the spec changes.
- SDK implementations are available.
- Real-world clients with reach implement the proposal.
- Real-world servers with reach implement the proposal.

The two work items line up with the first two criteria, since one is a specification proposal and the other is SDK work. The last two criteria concern adoption, and they count clients and servers separately.